Six months after launch, the maintainer of a Claude API greeting-card verse writer tries to reproduce the launch-day test score and cannot. Libraries have updated themselves, the test cases live in a shared spreadsheet, and somebody reworded the scoring rubric along the way.

The rubric edit alone ends the comparison. Scores from before and after a change to the grader, the function or judge that turns an output into a score, are not comparable. The old number and the new one cannot show whether the verses improved.

An eval stays reproducible over time under three conditions:

- The case set and the grader are versioned together, so each score belongs to one known pair.
- Dependencies are pinned.
- The environment is specified.

For this team, the spreadsheet and the rubric should move under one shared version.